Averages hide the problem in a hardware store's aisle assistant: most lookups feel fine, but the slow ones send customers off to find a clerk. The store's developer settles on a goal for the Claude API task, "p90 under 10 s", meaning that nine in ten tasks come in under ten seconds.

Given that target, `/claude-api latency-optimize` takes the metric and percentile from her words. It checks that the timing data can show that percentile, which depends on how many tasks were timed, and it starts from the changes that move p90.

For each result it says plainly whether the target is met. The current setup is timed beside the change in the same run, and a difference inside the noise is reported as "can't tell". Once a result meets the target, going further is her decision.